**Decision record: the pipeline credential for identity resources**

*Context.* A pipeline applies a configuration for the beta Anthropic Terraform provider on the Claude API. It manages `anthropic_workspace`, `anthropic_service_account`, `anthropic_federation_issuer` and `anthropic_federation_rule`, all of them organization resources.

*Option A: an Admin API key.* Rejected. Of the main organization types, such a key reaches workspaces, workspace members and external keys, and nothing more. Here it would cover `anthropic_workspace` and leave out the other three.

*Option B: the existing federation profile, scoped `workspace:developer`.* Rejected. Without `org:admin`, a login or federation profile has no view of service account or federation resources. Any plan, apply or destroy that reaches one ends in an error, with the resource still recorded in state.

*Option C: a federation rule with the `org:admin` scope.* Accepted. The rule targets a service account whose `organization_role` is `admin`, and the pipeline selects its Workload Identity Federation profile through `ANTHROPIC_PROFILE`.

*Consequences.*

- A rule scoped `org:admin` can be created in the Claude Console alone, so setting it up is a step outside Terraform.
- If the pipeline ever runs with a profile lacking `org:admin`, expect the Option B error. It reflects what the credential can see, and the resources may well still exist. Nobody should silence it with `terraform state rm`.
- Recovery is to hand the provider block that manages those resources an `org:admin` credential and run the plan once more. That plan settles the question: a service account or federation resource that is truly gone is listed for creation.